**Q: So if I want Claude to use Zapier's remote server through the Anthropic API, I only add its URL to my request and skip writing a client?**

That's right. The MCP connector, announced by Anthropic in public beta on May 22, 2025, lets developers connect Claude to any remote Model Context Protocol (MCP) server without writing client code. You add the remote MCP server's URL to your API request, which gives access to that server's third-party tools. Anthropic named Zapier and Asana as examples of providers whose remote MCP servers can be integrated this way, and said that its documentation lists more of them.